**Claude's Linear connector can look up people and teams as well as the work items, right?**

Right. The Linear connector's tool list in the Claude marketplace includes a matching pair for each. Teams have `list_teams` and `get_team`, and users have `list_users` and `get_user`. All four are named as list or get operations, and none of the connector's 22 tools is named for creating or updating a team or a user. They sit alongside the connector's tools for issues, projects, comments, cycles and documents, which together support what the listing describes as managing team workflows in Linear with natural language.